**Why can't Claude just fill in a typical tolerance for a common feature?**

The `customer-inquiry-intake` skill in Anthropic's Claude for Manufacturing plugin forbids it: "Never infer a tolerance." Claude is told not to take one from the feature type, from what is typical, or from the other dimensions on the print. The rule is also enforced structurally. A `specs` entry with no source reference is rejected by the contract, and the downstream `quote-build` skill blocks on it. The skill's registers reference explains the reasoning this way: "an unsourced tolerance is an inference, and inferences get priced and then contractually committed to." A guessed value would be priced into the quote, and the shop would then be bound to it.